**Fewer files returned than requested, with no error**

A Claude Files API list request might name ten file IDs and get only eight entries in `data`, with no error reported. The two absent IDs didn't resolve to files in the workspace, so the API omitted them. Subtracting the returned IDs from the requested ones shows which two they were. This silent omission is how the list endpoint behaves when IDs are passed as `ids[]` query parameters.